Phase 3 of the datapack-builder skill, from the investment-banking plugin in Anthropic's financial-services repository, builds the Excel workbook. It tells Claude to use the xlsx skill for all Excel file manipulation and to read the xlsx skill documentation before proceeding. The workbook's tabs are Executive Summary, Historical Financials, Balance Sheet, Cash Flow, Operating Metrics, Property Performance (if applicable), Market Analysis and Investment Highlights.